`quora-ads-creative-brief` is the creative skill within the Quora Ads Optimizer plugin, made by Automations.app and listed in the Claude marketplace. It both drafts and reviews concepts for Quora Ads in three formats: text, image and video. The concepts are handled by question intent and by verified landing-page claims.